A developer evaluating a travel-booking assistant has conversation logs in a private format, with speakers labeled "bot" and "customer" and flight searches pasted into the bot's text. She wants the conversations to show up properly in her eval report.

The hillclimb report, which displays eval results across variants, reads the hillclimb state schema (v2). There, each transcript entry is a `Turn` with two required fields. `role` is one of `"system"`, `"user"`, `"assistant"`, `"tool_call"` or `"tool_result"`. `content` is a string: markdown for user, assistant and system turns, and pretty-printed arguments or result for tool turns.

She maps "customer" to `user` and "bot" to `assistant`, and gives each flight search its own tool turns:

```json
[
  {"role": "user", "content": "Find a **morning** flight to Lisbon."},
  {"role": "tool_call", "content": "{\n  \"to\": \"LIS\"\n}"},
  {"role": "tool_result", "content": "{\n  \"flights\": 3\n}"},
  {"role": "assistant", "content": "I found three flights."}
]
```